**Q: I found an MCP extension marked Experimental that does just what I want. If I build on it, I'll at least get a heads-up before they break something, won't I?**

Don't count on it. At the Experimental stage, a Model Context Protocol (MCP) extension may receive any protocol change, at any time, without notice. Implementers can expect nothing from it: the design may change, or it may disappear altogether. The Extension Maintainer approves those changes.

An extension reaches this stage in one of two ways. Either an Extension Maintainer adds it, or any Maintainer creates a repository with the `experimental-ext-` prefix. Experimental is the first of the three lifecycle stages, ahead of Beta, where breaking changes are documented, and Stable.